A head buyer at a toy retailer plans each season in spreadsheets and relies on what two long-serving colleagues remember about past orders. Asked how ready her department is for AI, she wants a benchmark to compare against.

The merchandising and planning systems row of the readiness matrix in Anthropic's Enterprise AI Transformation Guide for Retail gives one. Spreadsheet-driven work and tribal knowledge, meaning know-how held in people's heads, earn 1-2 points, the "Building foundation" level. Centralized planning tools with historical analytics earn 3-4, "Growing capability." AI-augmented demand forecasting and automated replenishment earn 5-6, "Transformation ready."

Her department fits the first description, so she enters a 1 or 2. That score joins those for seven other dimensions, and the total determines which transformation path the guide recommends for the whole company.